**Q: I'm looking at Anthropic's k12-teacher-skills repository. Does a math lesson plan get a different outline if the teacher uses Illustrative Mathematics?**

No, the outline is shared. The math reference file of the `k12-lesson-plan-creation` skill (`references/math.md`) sorts teachers into two paths: IM-confirmed, when there are signals that the teacher uses Illustrative Mathematics, and not IM-confirmed otherwise. Both paths use the same five lesson-plan sections, in this order:

1. At a glance
2. Learning goal
3. Vocabulary & anticipated challenges
4. Lesson sequence
5. If you adapt this lesson

The curriculum branch changes what goes inside the plan, such as whether IM-specific terminology may appear, but the five headings stay the same.